A marketing agency runs each client's Claude jobs in a separate workspace and puts unfinished jobs on one shared queue. Any worker can pick up any job with its own credentials, and the developer asks whether that is sound.

It isn't, because tokens from Resumable Messages have a scope. Resumable Messages is the Claude Messages API beta (header `resumption-2026-10-08`) that continues a stopped turn with a resumption token. Only the organization and workspace that received a token can use it. An `available_on_other_model` token is additionally bound to the platform.

The queue should record which workspace received each token and route the job to a worker in that same organization and workspace. If the agency runs on Amazon Bedrock (`bedrock-mantle` or `bedrock-runtime`), the AWS account takes the place of the organization and the workspace, so routing goes by AWS account.